**I've written Go for ten years and I'm handling Claude Managed Agents events for the first time. What naming should I expect for the event types, and is the agents path lowercase like in the Python snippets?**

Expect capitals. The Anthropic Go SDK spells the path to agents with a capital B and a capital A, unlike Python's `client.beta.agents`:

```go
client.Beta.Agents
```

For events, look for types whose names begin with `BetaManagedAgents`. That prefix, usually written `BetaManagedAgents*`, marks the Managed Agents event types in Go. Both names contain "Beta" and belong to the SDK's beta support for Managed Agents. The full type list and the method signatures are in the `anthropic-sdk-go` repository, `https://github.com/anthropics/anthropic-sdk-go`.